The clinical-trial-protocol skill in anthropics/healthcare tells Claude to generate 3-5 dose modification tables in Section 6.2, one for each major toxicity category relevant to the intervention. It supplies templates for hematologic, hepatic, renal and intervention-specific toxicity. The first three share six columns: toxicity, CTCAE grade (the adverse event severity grade), action, hold until, dose level on restart and discontinuation criteria. In the renal table the second column may instead give CrCl, meaning creatinine clearance.